**Inspection checklists for twelve building types**

A home-inspection software vendor pastes a different checklist into the prompt for each building type, and the twelve text blocks drift apart with every edit. The lead developer wants each one packaged in a standard form and handled through an endpoint.

Agent Skills on Claude Platform address the packaging. A skill has a folder structure, uses the `SKILL.md` format and follows a defined loading behavior, so each checklist can become a skill laid out in that form. The endpoint side is the Skills API, whose path is `/v1/skills`.

The work therefore splits in two. Folder structure, `SKILL.md` format and loading behavior are explained in the Agent Skills overview on platform.claude.com. Use of `/v1/skills` is explained in the Skills Guide, which also has migration steps for code that uses `skills-2025-10-02`.